**Download Code Artifact Version Content: path parameters**

Download Code Artifact Version Content is an endpoint of Anthropic's Compliance API, part of the Claude API, that streams the content of one version of an Artifact. Its route is:

```
GET /v1/compliance/apps/code/artifacts/{artifact_id}/versions/{version_id}
```

The route has two path parameters, both strings. `artifact_id` says which Artifact to read, and `version_id` says which of that Artifact's versions to return. A `404` comes back when the Artifact doesn't exist, the API key cannot read it, the version is no longer kept, or the organization's customer-managed encryption key can't be used.